**How Zoom Rooms granular scopes are built**

Anthropic's knowledge-work-plugins GitHub repository contains a partner-built Zoom plugin for Claude, which helps plan, build and debug Zoom integrations. Its OAuth skill includes a reference file, `granular-scopes.md`, that pairs Zoom API endpoints with granular OAuth scopes, the permission strings listed for each endpoint. For the Zoom Rooms, Zoom Rooms Account and Zoom Rooms Calendar groups, every listed scope follows one pattern:

```
zoom_rooms:<action>:<resource>:<level>
```

The action is one of `read`, `write`, `update` or `delete`. The level is either `admin` or `master`. The resource names the thing being acted on.

The five core room endpoints show the pattern clearly, and the file gives each of them both an `:admin` and a `:master` form. List Zoom Rooms takes `zoom_rooms:read:list_rooms`. Get Zoom Room profile takes `zoom_rooms:read:room`. Add a Zoom Room uses the `write` action, as `zoom_rooms:write:room`, while Update a Zoom Room profile uses `zoom_rooms:update:room` and Delete a Zoom Room uses `zoom_rooms:delete:room`.

A room's settings are a different resource from its profile. Get Zoom Room settings is listed with `zoom_rooms:read:room_settings:admin` or `zoom_rooms:read:room_settings:master`, and Update Zoom Room settings with `zoom_rooms:update:room_settings:admin` or `zoom_rooms:update:room_settings:master`.

Location is a third resource. The endpoint Change a Zoom Room's location is mapped to its own scope, `zoom_rooms:update:room_location`, at the `:admin` or `:master` level, and not to the `zoom_rooms:update:room` scope that covers profile updates.